**The inner `HTTPTransport()` of a wrapper transport**

`httpx.HTTPTransport()` often sits inside a wrapper transport, a class that adds its own logic and delegates the request to it. With the `anthropic` Python SDK 1.x, the package this inner object comes from decides what the SDK receives. Left on old `httpx`, it makes the wrapper hand the SDK `httpx.Response` objects. It has to be switched to `httpx2`, the fork that 1.x uses, together with the wrapper's base class:

```python
import httpx2

class TracingTransport(httpx2.BaseTransport):
    def __init__(self):
        self._inner = httpx2.HTTPTransport()
```